Greta, a research software engineer, asked Claude to run a simulation fix on her own machine. Instead of starting, Claude replied with a card listing three directories, and she wonders what it wants.

The card belongs to Projects in Claude Code (public beta on Pro, Max, Ultra, Team, and Enterprise plans), where a task's thread can run on your computer through Remote Control. The project has a list named **Folders Claude can use without asking** under **Project settings > Environment**. For any folder outside that list, Claude answers with an **Allow Claude to work in a folder on your computer** card.

Since her card lists several folders, Greta picks the one holding the simulation code and clicks **Allow once**. The thread then runs in auto mode if that's available and on, so Claude runs commands and edits files in that folder without asking each time.